**What happens when external storage has no transcript to load**

If a `SessionStore` can't supply the transcript a Claude Agent SDK run asks for, the run uses the real config directory in place of a temporary one. The two languages then diverge on continuing a conversation: Python picks up the newest local session, which is the result of `continue_conversation=True`, while TypeScript begins a new session under `continue: true`. They agree when a session ID is given. The ID goes through to the subprocess and the local transcript is resumed just as it would be with no store, which is how `resume` falls back.